A job board sorts thousands of new postings a day into categories with Claude Haiku 5.5 (`claude-haiku-5-5`). Each call repeats the same category list, and the developer wants to stop paying full input price for identical text. She measured the prompt long ago on Claude Haiku 4.5 and is unsure whether it is big enough to reuse.

The feature she needs is prompt caching, and on Claude Haiku 5.5 the minimum cacheable prompt length is 512 tokens. A shorter prompt cannot be cached. Her old measurement is out of date, because Claude Haiku 5.5 uses a newer tokenizer that counts the same text as approximately 30 percent more tokens than Claude Haiku 4.5 did. She should recount and compare the result with 512. On Claude Haiku 5.5, for prompts up to 100,000 tokens, cache reads cost $0.01 per million tokens, against $0.10 for ordinary input.